**Expired or removed users on a device with no deployment mode restriction**

On Claude Desktop 2.37337.0 or later, a device taken off the Enterprise Admin Console normally slips back to the console's configuration at its next launch if the profile lacks a key restricting the deployment mode (`forceLoginOrgUUID` fills that role for standard Claude Desktop). The result differs when an administrator removed the user from the organization or the user's sign-in there has expired. The app then doesn't return to the console's configuration. It displays the organization's sign-in screen or a prompt labeled **Restart required**.